`ant profile activate <name>` writes the file `<config_dir>/active_config`, where `<config_dir>` is the Claude SDK's configuration directory. The file has a single line, and its contents supply the active profile name, ranked after `$ANTHROPIC_PROFILE` and before the fallback name `default`. One other `ant` CLI command writes the same file: `ant auth login` does so when it names a profile, or when `active_config` doesn't exist yet.